**Looking at one agent among several in a Managed Agents session**

When several agents cooperate in one Claude Managed Agents session, you may need to see what a single agent did, stop it, or put its work away. That is possible because each agent has a separate event stream, which belongs to its session thread. Threads are the unit that you list, interrupt and archive, the place where you read an agent's events, and the scope across which you handle tool permissions. The feature is part of multiagent orchestration, a beta capability that uses the `managed-agents-2026-04-01` beta header.